Claude Managed Agents users have no work to do for the prefix check on Claude Fable 5.2 and Claude Mythos 5.2. The same holds when the Claude Agent SDK, Claude Code or claude.ai constructs the requests. The prefix check is the Claude API's test of whether the `system` prompt, `tools` or earlier messages changed ahead of a thinking block, and a failure returns a 400 error. It is code that assembles its own requests that needs review.